**The restart command in our Agent Sandbox `v1beta1` runbook has no deployment name after it. Typo? For self-hosted Claude Managed Agents I normally restart just `deployment/cma-dispatcher`.**

It's written that way on purpose. In the move to `v1beta1` on GKE, the command that follows the sandbox chart's `helm upgrade` is:

```bash
kubectl -n cma rollout restart deployment
```

This restarts the dispatcher, which polls the server for work and gives each session its own sandbox pod, and also any egress gateway in that environment's namespace. Replace `cma` with the namespace of the environment that you're switching, and do it for each environment.

Watch the Helm result before going further. The move continues only after the upgrade succeeds.